**Briefing: The Zoom Plugin's Multi-Platform Video SDK Use Case**

The Zoom plugin is a partner-built Claude plugin kept in Anthropic's knowledge-work-plugins repository on GitHub. It helps people plan, build, and debug Zoom integrations. Among its use-case guides is one titled "Native Video SDK Multi-Platform Delivery", which addresses teams that build a single product for four targets: Android, iOS, macOS, and Unity. The guide's goal is to ship one product experience on all four while three things stay aligned between them: token auth, session behavior, and upgrade policies.

**Skills involved.** The use case chains six skills:

- `zoom-video-sdk`
- `zoom-video-sdk-android`
- `zoom-video-sdk-ios`
- `zoom-video-sdk-macos`
- `zoom-video-sdk-unity`
- `zoom-oauth`

Four of the six are named for the target platforms, one for each. The other two, `zoom-video-sdk` and `zoom-oauth`, carry no platform in their names.

**Recommended delivery model.** The guide sets out four steps in numbered order. A team first standardizes the contract of its backend token service. Second, it keeps the session state machines of the platforms consistent with one another. The third step is to version-lock each platform release and to run compatibility checks before rollout. Last comes maintaining fallback plans, kept separately for each platform, for APIs that get renamed or deprecated.

The steps line up with the goal: the first concerns token auth, the second concerns session behavior, and the third and fourth concern releases and changing APIs.